**`webhook_wait_timeout_ms`**

`webhook_wait_timeout_ms` sets how long the RTMS bot example in the Zoom plugin waits for Zoom's `meeting.rtms_started` webhook before giving up. The plugin is a partner-built Claude plugin in anthropics/knowledge-work-plugins, and RTMS means Real-Time Media Streams. The default is 300000 milliseconds, or 5 minutes. The example recommends a larger value when meetings may start late and a smaller one when fast failure detection is needed.

```javascript
webhook_wait_timeout_ms: 300000      // Wait 5min for webhook (default: 5min)
```